A staff accountant preparing his first statement of where cash came from and went is unsure whether to begin with profit or take the other permitted route. The financial-statements skill, part of the finance plugin in Anthropic's knowledge-work-plugins repository, addresses this in its GAAP notes on the cash flow statement (ASC 230 / IAS 7). It calls the indirect method the most common: start with net income, then adjust for non-cash items. The direct method is permitted too, but the skill describes it as rarely used and notes that it requires a supplemental indirect reconciliation. Choosing direct therefore still leaves him preparing that reconciliation. The skill's own cash flow reference format uses the indirect method, opening with net income (loss). Its statements are meant for review by qualified financial professionals before reporting or filing.